To build a PowerPoint deck when no Office app is open, Claude is instructed to work through code. It writes a short script in Python, uses the `python-pptx` library inside it, and executes the script with Bash, which leaves a `.pptx` file on disk. This is the build method of the `pptx-author` skill, which sits in the market-researcher agent plugin of Anthropic's financial-services repository and serves headless managed-agent runs.